`List` actions with plural nouns authorize a `GET` on a collection route in the `aws-external-anthropic` IAM namespace of Claude Platform on AWS. `ListModels` goes with `/v1/models`, `ListFiles` with `/v1/files`, `ListSkills` with `/v1/skills` and `ListBatchInferences` with `/v1/messages/batches`. `ListUserProfiles` goes with `/v1/user_profiles`. For Claude Managed Agents, `ListAgents` goes with `/v1/agents` and `ListSessions` with `/v1/sessions`. These seven are Data events in CloudTrail, the class for high-volume, data-plane operations.